Every name that the tunnel client lists needs a route in the proxy when you run an MCP tunnel stack for Claude Enterprise on Docker Compose. The names sit under `servers` in `config/tunnel-client.yaml`, while the routes belong in `config/mcp-proxy.yaml`. If you add a server name and forget its route, write the missing route and apply it. The proxy's log message for this gap is `no route for host`.